**`web_fetch` and `web_search` on Amazon Bedrock**

`web_fetch` and `web_search` are not supported for Claude Managed Agents on Amazon Bedrock. The restriction is enforced when an agent is created with the beta endpoint `POST /anthropic/v1/agents`: if a `configs` entry (a per-tool configuration inside the request's `tools` array) names either tool, the request fails with a 400 error.